**What pieces do I need so that no paused tool call gets missed in unattended, scheduled Claude Managed Agents runs?**

Build two, both aimed at tool calls paused with `evaluated_permission: ask`, which wait indefinitely because nobody streams a scheduled session.

1. A handler for the `session.status_idled` webhook. You register its URL in Console. When it fires, it lists the session's events and answers each paused call with `user.tool_confirmation`.
2. A timer that lists the events of sessions that are `running` and answers the paused calls it finds there. This one is needed because the webhook might not come when async tools (`async_tools`) are enabled.

Answer each call once, and deny it unless the user has supplied a rule for it.